Some time ago, a structural biologist tried an AI tool on a hard problem, was unimpressed, and has used AI only for tidying emails since. A project idea sits in her notebook, scaled down to what she thought was feasible.

Her judgment may be out of date, because AI capabilities are advancing rapidly. "Find the edge of Claude's evolving capabilities," a section of the Claude Academy course AI Fluency for Scientists (beta), teaches that being truly AI literate requires staying adaptive, keeping an experimental mindset and learning to think bigger about what is possible. On completing it, she will have a first-hand sense of how far AI can go today and a more ambitious version of one of her own ideas.